# Design note: two page types in an organization inventory tool

Our inventory tool is written in Go on the Anthropic Go SDK (`anthropic-sdk-go`). It lists users, workspaces and what each workspace contains, using the beta services under `client.Beta.Organization`. The `List` methods that it needs do not share one return type, so the tool keeps two code paths.

**Methods that return `*pagination.Page[...]`:** `Users.List`, `Workspaces.List` and `Workspaces.Members.List`.

**Methods that return `*pagination.PageCursor[...]`:** `Workspaces.RateLimits.List` and `Workspaces.ServiceAccounts.List`.

The split runs through the workspace sub-services. Members sit on one side, and rate limits and service accounts sit on the other. We declare result types explicitly so that the difference is visible to readers.

```go
var err error

// GET /v1/organizations/users
var users *pagination.Page[anthropic.BetaOrganizationUser]
users, err = client.Beta.Organization.Users.List(ctx,
	anthropic.BetaOrganizationUserListParams{})

// GET /v1/organizations/workspaces/{workspace_id}/rate_limits
var limits *pagination.PageCursor[anthropic.BetaWorkspaceRateLimit]
limits, err = client.Beta.Organization.Workspaces.RateLimits.List(ctx, workspaceID,
	anthropic.BetaOrganizationWorkspaceRateLimitListParams{})

// GET /v1/organizations/workspaces/{workspace_id}/service_accounts
var accounts *pagination.PageCursor[anthropic.BetaServiceAccountWorkspaceMember]
accounts, err = client.Beta.Organization.Workspaces.ServiceAccounts.List(ctx, workspaceID,
	anthropic.BetaOrganizationWorkspaceServiceAccountListParams{})
```

The tool only reads, and two neighboring write methods are deliberately left out of it. One is `Workspaces.ServiceAccounts.Add(ctx, workspaceID, anthropic.BetaOrganizationWorkspaceServiceAccountAddParams)`, which shares the service account listing path but uses POST and returns a single `*anthropic.BetaServiceAccountWorkspaceMember`. The other is `Users.Remove(ctx, userID)`, which sends DELETE /v1/organizations/users/{user_id}, needs no params struct, and returns `*anthropic.BetaOrganizationUserRemoveResponse`.